**Where's the error message on a failed batch request? Claude Go SDK, looking at `r.Error` and not finding it.**

Go one level deeper. On an `anthropic.MessageBatchErroredResult` named `r`, the API error is nested at `r.Error.Error`, which has `Type` and `Message` fields:

```go
case anthropic.MessageBatchErroredResult:
    fmt.Printf("[%s] %s: %s\n", result.CustomID, r.Error.Error.Type, r.Error.Error.Message)
```

The case belongs in the type switch `switch r := result.Result.AsAny().(type)` that you run on each Message Batches API result. Look at `Type` before you queue a retry. The value `"invalid_request_error"` means that the request has to be fixed before it is resubmitted. Logging `CustomID` alongside both fields shows which request needs the correction and what the API reported about it.